Claude Code and `docker compose` should stay out of the terminal that you use for calling a self-hosted Claude Managed Agents server. The reason is shared configuration: both programs read the two environment variables that redirect the SDK and the `ant` CLI to your server. Once those are set, a command such as `ant beta:agents list` lists agents from your server, and every other `ant` command reaches it too. The variables are `ANTHROPIC_BASE_URL`, for the server address, and `ANTHROPIC_API_KEY`, for the server API key.